# Worked example: reading Claude Tag spend during a promotional credit

An analyst has been asked what Claude Tag, Claude's Slack integration, is likely to cost the organization this month. The analyst has permission to view the organization's Analytics dashboard, which is all that is needed to open its Claude Tag section at `claude.ai/analytics/claude-tag`.

After picking a period within the current month, the analyst reads the total spend and the projected month-end spend. The page also breaks spend down by channel, by DM versus channel, and by kind of work, and it shows any promotional credit. Two properties affect how the numbers are read: the data refreshes once a day, and billed figures appear after the organization's discount.

The **Spend by channel** table has both a **Billed** column and a **List price** column, because the chosen period falls within the current month. One busy channel, `#support-triage`, shows $0.00 under **Billed** and a nonzero amount under **List price**. This is how usage covered by a promotional credit is displayed: nothing billed, with the list price shown beside it. The analyst uses the CSV export of spend by channel to share the breakdown.

The team then wants a lower spend limit on `#support-triage`. A spend limit caps how much of the organization's usage balance Claude Tag can draw each billing period. The analytics page has no controls, so the change is made on the usage page at `claude.ai/admin-settings/usage/claude-tag`. The two pages link to each other.